**Default platform for agents built in Claude Code**

Managed Agents became the default basis for agents built with one Claude Code skill in release 2.1.326. A user who prefers to host the agent loop personally falls outside that default, as Anthropic's changelog puts it: "unless you want to host the agent loop yourself". The skill that received this change is `/claude-api`.